`inference_data_privacy` is a read-only attribute on each entry of `items` in the `anthropic_beta_workspaces` data source of the Anthropic Terraform provider, which is in public beta. It describes where a Workspace's retained inference data and transcript copies go, and whether Anthropic's human review applies. Three read-only attributes are nested inside it:

```
items.inference_data_privacy.human_review
items.inference_data_privacy.safeguards_storage
items.inference_data_privacy.transcripts_storage
```

Terraform reads `inference_data_privacy` only when `efs-2026-10-01` is in `betas`, the list of values sent in the `anthropic-beta` header.